`email` and `profile` are two of the four scopes in signing in with Claude (beta). `email` adds the person's email address to the ID token and `profile` adds their name, and each depends on `openid`, the scope that yields an ID token identifying who signed in. The fourth scope is `offline_access`. Both client types can request any of the four.